The team behind a recipe-planning assistant is building a dashboard that shows whether each request matched the previous one, and it needs to know which states to display. Cache diagnostics on the Claude API compares a request with the one named in `diagnostics.previous_message_id` and reports through the `diagnostics` field of the response `Message`. That field takes one of three values:

- `null`
- `{"cache_miss_reason": null}`, meaning the comparison had not finished
- `{"cache_miss_reason": {...}}`, meaning a reason is attached

A plain `null` has three possible causes. The request may have left out the `diagnostics` object. It may have been a first turn with `previous_message_id` set to `null`, leaving nothing to compare. Or nothing diverged before the last cache breakpoint (the last point marked for caching by `cache_control`). The dashboard should therefore read `null` as a match only on turns that sent a real previous `id`.